Before writing any infrastructure code, the platform engineer for a travel itinerary app has to decide which cloud will hold the safety data from Claude requests. The company is adopting Enterprise Frontier Safeguards (EFS), which is in beta and writes Sealed Safety Data (prompts, responses, and model reasoning encrypted in Anthropic's format) to a bucket the customer owns.

The choice of provider follows from where the app uses Claude:

- **Claude Platform** (the Claude API, set up in the Claude Console): Amazon S3 or Google Cloud Storage.
- **Claude Platform on AWS:** Amazon S3.
- **Claude Models on Google Cloud (Anthropic managed):** Google Cloud Storage.

If the travel app calls Claude Platform, the engineer can pick either provider. Using Claude Platform on AWS means an S3 bucket, while the Anthropic-managed Google Cloud offering means a Cloud Storage bucket.